**Where in the Anthropic Go SDK are the adaptive thinking types defined, and how is the value supposed to be built? My editor's autocomplete offers no constructor.**

Look in `anthropic-sdk-go/message.go`, home of `ThinkingConfigParamUnion` and `ThinkingConfigAdaptiveParam`. Autocomplete isn't hiding anything: a `ThinkingConfigParamOfAdaptive` helper doesn't exist. Write the union as a struct literal yourself. Its `OfAdaptive` field expects a pointer, so declare the variant and take its address:

```go
adaptive := anthropic.ThinkingConfigAdaptiveParam{Display: anthropic.ThinkingConfigAdaptiveDisplaySummarized}
thinking := anthropic.ThinkingConfigParamUnion{OfAdaptive: &adaptive}
```

Assign the result to `Thinking` in `anthropic.MessageNewParams`. Adaptive thinking, where Claude picks when and how much to reason, is the recommended mode for Claude 4.6+ models.